**`setup_template_version` and `status` on a new record**

`setup_template_version` and `status` are fields of the External Storage object returned when a bucket is registered for Enterprise Frontier Safeguards (EFS, in beta) customer-owned storage. Right after registration, the first is `null` and the second is `{"type": "pending_configuration"}`. The same Admin API response has `"type": "external_storage"`, repeats your `display_name` and `provider_config`, and carries `created_at` and `updated_at` timestamps. An excerpt:

```json
{
  "type": "external_storage",
  "status": {"type": "pending_configuration"},
  "setup_template_version": null,
  "created_at": "2026-10-08T17:00:00Z",
  "updated_at": "2026-10-08T17:00:00Z"
}
```